An organization's policy on structured outputs decides whether one piece of Claude Academy course code works on Claude Models on Google Cloud (Google managed). If the policy allows structured outputs, the judge can run there; if it does not, the judge will not run. The judge in question appears in "Build a minimum viable eval," a lesson of the course "Introduction to Evals."